**Before we roll out `claude-opus-5-6`, I want to check which organization rate limits it falls under. What's the shortest route in Python?**

Pass it as the `model` query parameter on the Rate Limits API's organization endpoint, `/v1/organizations/rate_limits`:

```python
import anthropic

client = anthropic.Anthropic()

for entry in client.organization.rate_limits.list(model="claude-opus-5-6"):
    for limit in entry.limits:
        print(f"{limit.type}: {limit.value}")
```

The parameter takes any model ID or alias, and the response holds only the entry that contains it. Any model that your organization has access to matches its group. A string that matches no group produces a 404 error, so handle that case. The call needs Admin API credentials, and `model` works on the organization endpoint only.